A new hire at a parking-garage software firm wants each Claude reply tagged with an identifier in the logs. Her editor's autocomplete turns up an attribute that begins with an underscore, and she skips it, having learned that such names in Python are usually internal. She starts generating her own tags instead.

The attribute is `_request_id`, and in the Anthropic Python SDK it is a public property despite the prefix. Application code may read it and log it. Every response object has it, filled from the `request-id` header, and it is the value to log when reporting failures to Anthropic.

```python
message = client.messages.create(
    model="claude-opus-5-6",
    max_tokens=1024,
    messages=[{"role": "user", "content": "Draft a notice that level 3 is closed."}],
)
print(message._request_id)
```

The printed value looks like `req_018EeWyXxfu5pfWkrYcMdjWG`.